**Whole application or one call: where a Java timeout belongs**

The scope of a time limit decides where it goes in code that uses the Anthropic Java SDK. A limit meant for everything the client sends to the Claude API is set while building that client:

```java
AnthropicOkHttpClient.builder().fromEnv().timeout(Duration.ofSeconds(30)).build();
```

A limit meant for a single message request travels as a second argument next to `params`, the `MessageCreateParams`:

```java
client.messages().create(params, RequestOptions.builder().timeout(Duration.ofSeconds(30)).build());
```

Both forms take a `java.time.Duration`. The second needs `import com.anthropic.core.RequestOptions;`. Either one replaces the 10-minute default for non-streaming requests within its scope.